**Is zero data retention a company-wide thing with Anthropic? I'm assuming any new org we create on Claude Models on Google Cloud (Anthropic managed) inherits it.**

That assumption is wrong. A zero data retention (ZDR) arrangement on another Anthropic organization doesn't carry over to your organization for Claude Models on Google Cloud (Anthropic managed). To get ZDR there, request it from your Anthropic account representative.

Even once granted, an arrangement might not apply to every model. Covered Models, including Claude Opus 5.6, require 30-day data retention unless your organization qualifies to use them under ZDR. Review the data retention terms before you move any workload that relies on ZDR, whether it comes from another Anthropic organization or from Claude Models on Google Cloud (Google managed).